**Q: I've looked after our Frontify library for years and I'm fussy about structure. What does the Frontify plugin give Claude for arranging content and labelling it?**

A: The Frontify plugin's listing in the Claude marketplace says users can sort files into folders or collections and apply metadata, and its tool list covers both. For arranging content, the listed tools include `frontify_create_folder`, `frontify_create_collection`, `frontify_add_collection_assets` and `frontify_create_project`. On the labelling side, they include `frontify_add_asset_tags`, `frontify_add_asset_targets`, `frontify_add_custom_metadata` and `frontify_create_custom_metadata_property`. Custom metadata appears twice among those names: one tool is named for adding custom metadata, and the other for creating a custom metadata property.